A developer who wants a script to mark a Security posture control as Completed or Accepted risk cannot do it with the Compliance API, which has no ability to create such a record. These records are attestations, statements by a person about where the organization stands on a control. Someone who can attest enters them in claude.ai, on the Security posture page. Reading them is the part that the Compliance API handles.